# Troubleshooting: a published Claude directory plugin behaves differently than expected

These entries apply to a plugin bundle submitted to the Claude directory through the developer portal at claude.ai/directory/manage.

## Part of the plugin loads on one surface and not on another

**Symptom:** The plugin's status is **Published**, but one of its components loads for a person on one surface and is missing for someone on another.

**Likely cause:** claude.ai, Cowork, and the Claude desktop and mobile apps draw on the same directory, so the listing itself is common to all of them. Component loading is not. Each surface determines which of a plugin's components load.

**What to do:** Compare the plugin's components against what each surface supports before treating the difference as a fault in the listing.

## A new version has not replaced the old one

**Symptom:** The developer pushed an update, and the directory still offers the earlier version.

**Likely cause:** Updating a plugin after publication is allowed, but a new version is followed through the scan, review, and publishing, and it may still be at one of those steps.

**What to do:** Open the plugin from **Submissions** and read the card under its name. For a **Published** plugin, the card reports what is happening with any newer version, such as being scanned, waiting with a reviewer, or not passing. A newer version that fails leaves the published one unaffected. Action is needed only when the card names a newer version that needs changes.

## Nothing is waiting on the developer, but an answer is needed

Open the plugin's menu in the portal and select **Get help** or **Contact Anthropic**. Include the listing's name, the submitting organization, and the status shown.